`BetaPluginMarketplace` is the object returned by Get Plugin Marketplace (`GET /v1/organizations/plugin_marketplaces/{marketplace_id}`), an endpoint of the Claude API's beta Plugins API for Claude Enterprise organizations. The documented example 200 response contains ten top-level fields: `id`, `created_at`, `default_installation_preference`, `last_sync_ended_at`, `last_sync_read_sha`, `name`, `owner`, `source`, `sync_status` and `type`. In that example `owner` is a nested object and the other nine values are strings.